**How to Start Using AWS Agents for DevSecOps in Claude Code**

These steps cover AWS Agents for DevSecOps, a Claude marketplace plugin that lets you reach your AWS Ops Agent and AWS Security Agent capabilities from Claude Code. You direct both agents by conversation, from the editor you are already working in.

**Step 1: Install the plugin.** Installation comes before any configuration.

**Step 2: Configure your AWS credentials.** Do this after installing and before sending prompts.

**Step 3: Know what carries over.** The plugin's listing states that it attaches to the Agent Spaces you already have. It also says that every IAM (Identity and Access Management) policy, tool allowlist and integration setting you have configured is respected.

**Step 4: Ask in natural language.** The listing offers four sample prompts:

- "Investigate why my service is returning 500 errors"
- "Scan this directory for security vulnerabilities"
- "Run a pentest against my staging endpoint"
- "What's alarming in my Grafana dashboards?"

In the third prompt, "pentest" is short for penetration test.

**What an incident prompt draws on.** When you ask about a production incident, as the first sample prompt does, the plugin investigates by running queries. It looks at three kinds of data, namely logs, metrics and traces, and it queries them across the observability tools that you have connected.